**Manual (@claude steward)** is the repository setting under which Claude's PR Steward starts on request. A person with write access triggers it in one of two ways: by commenting `@claude steward` on the pull request, or by adding the `claude-pr-steward-watching` label. Either trigger can start PR Steward on a draft pull request. Neither one starts it on the other kinds of pull requests that PR Steward skips. PR Steward also starts on the pull requests of a developer who selects **Act on its own**.